**Reply to a budget request for a Claude app eval**

*A manager asked for the cost of evaluating the company's Claude-powered meeting-notes feature by end of day. The engineer's answer follows.*

I can't give you a figure I'd stand behind yet, and here is why.

An eval sends a set of example inputs through the feature and grades each output, so it makes paid calls to Claude. I could guess how many tokens each case consumes, but such guesses are routinely off by 3-10×. The estimate has to rest on at least one measured run.

The method is short. I run a pilot, which is a small trial of the eval, read the `usage` it reports, and multiply up to the full set of cases. You suggested averaging our historical logs instead. The pilot is the proper basis, so I won't derive the number from a log survey.

I also can't start the pilot this afternoon. Dana owns this eval, and we are still refining the rubric, the description of what a good summary looks like. While a design question like that is open, even a small pilot waits. I need Dana's explicit OK before the first paid call, since running early would cost more in trust than in tokens.

After the pilot, I'll check that each metric on each row is present and plausible before anything goes to you, into `metrics.md` or into `report.html`. If a column that should never be zero contains a zero, I'll hold the output back and fix the runner first.